**Being asked to pick an account when signing in to Claude Desktop**

A Claude for Government member who has just signed in to one app and then signs in to Claude Desktop in the same browser is routed through the identity provider, which may prompt for the account to use. That behavior dates from release 2026.09.22.1. A member might also see the requesting application's name, or a warning that the request's network address differs from the browser's. Both appear on the device sign-in approval page, which gained them in the same release.